**Q: Order of sections in minutes drafted by the claude-for-legal board-minutes skill?**

The board-minutes skill in Anthropic's corporate-legal plugin lays out a standard structure, which Claude is told to adapt to the user's house format:

1. Header block, with the meeting type or committee name, company name, date and location
2. Opening
3. Attendees
4. Approval of the previous minutes
5. Agenda items, one section per item
6. Adjournment
7. Signature block

The location line can also show that the meeting was telephonic or held by video conference. Adjournment uses standard language giving the time and noting there was no further business. The signature block holds the secretary's signature line, and some formats add a countersignature by the chair.